**Two routes for rolling out an organization's plugin**

Organization settings on claude.ai and Claude Code managed settings are the two ways an organization on a Team or Enterprise plan can roll out a plugin it built to every member. Organization settings put the plugin on members' claude.ai accounts, where chat and Cowork use it. Claude Code managed settings make Claude Code install the plugin on developers' machines. The two routes reach different people, so the choice depends on who needs the plugin.